**A setting skipped on one platform, needed on another**

A meal-kit company's support bot runs on Claude Platform, where the engineer never chose a destination for readable conversation copies and safety records. She is now repeating the setup on Claude Platform on AWS and plans to copy her old checklist unchanged.

The checklist needs one more step. In Enterprise Frontier Safeguards (EFS, in beta), the **Safety Case and Transcript storage** setting controls where Anthropic sends Transcripts (readable prompts and responses) and Safety Cases (records with status, policy categories and any enforcement action). Whether it must be set depends on the platform:

| Platform | Setting |
| --- | --- |
| Claude Platform | Optional |
| Claude Platform on AWS | Required by EFS |
| Claude Models on Google Cloud (Anthropic managed) | Required by EFS |

For the Claude Platform on AWS workspace, she has to provide her own bucket for Transcripts and Safety Cases.